**Refusing to start without the organization's settings**

An IT administrator, Darnell, manages his engineers' Claude Code rules centrally. He wants a session on company hardware to stop at launch if it can't download those rules, rather than carry on without them.

In Claude Code self-hosted environments (public beta on Team and Enterprise plans), a runner process executes cloud sessions on your infrastructure, and sessions fetch server-managed settings from Anthropic's API. To keep such a session from starting when the fetch fails, Darnell puts this in the `managed-settings.json` in the runner image:

```json
{
  "forceRemoteSettingsRefresh": true
}
```

A reply that the organization has no server-managed settings counts as a successful fetch, so that case still starts. He must leave the key off runners that serve Claude Tag channel sessions, which fail to start with it. Sessions that use Bedrock or Agent Platform don't fetch these settings and start regardless.